Sofia attached a slow lookup script that runs each time she submits a prompt in Claude Code. It takes about 45 seconds and keeps getting cut off, though her other scripts run for minutes.

Each Claude Code hook has a `timeout` field controlling how long it may run. Defaults by hook type:

- Command, HTTP and MCP tool hooks: 600 seconds
- Prompt hooks: 30 seconds
- Agent hooks: 60 seconds

Certain events carry their own defaults:

- `UserPromptSubmit`, `Interrupt`, `PreModelSwitch` and `PostModelSwitch`: 30 seconds
- `MessageDisplay`: 10 seconds
- `SessionEnd`: hooks share a budget of 1.5 seconds

Sofia's script is a command hook, but it runs on `UserPromptSubmit`, so it gets 30 seconds. Setting `timeout` on that hook to a longer value gives the lookup room to finish.